**Questions to settle before adopting MCP tunnels on Claude Platform**

**When is an MCP tunnel the right feature?**
It fits when an MCP server runs in a private network and Anthropic's back end needs to reach it without you opening an inbound port. A connector called cloudflared, running in your network, establishes an outbound-only connection that the requests then use.

**Is it generally available?**
No. MCP tunnels on Claude Platform are in research preview. Access is by request at https://claude.com/form/mcp-tunnels.

**Which route does a request take?**
It leaves Anthropic's back end over outer mTLS and reaches the tunnel edge, the Cloudflare servers that cloudflared dialed. From there it follows the open connection to cloudflared, continues to the proxy (Anthropic's routing component in your network), and is routed by hostname to the target MCP server, called the upstream. The response comes back over the same hops in reverse order.

**Can the transport provider read the traffic?**
It cannot read payloads in either direction. Within the tunnel's plaintext WebSocket stream, Anthropic's back end and your proxy complete a second handshake, known as inner TLS. The proxy presents a server certificate signed by a certificate authority (CA) you registered on the tunnel, and the private key is held only by you.

**Who creates that certificate?**
That depends on the provisioning mode. In the manual flow you generate the CA and certificate yourself and register the CA in the Claude Console. With programmatic access, a setup component generates them locally and registers the CA, which requires a Workload Identity Federation rule with the `workspace:manage_tunnels` scope.